**Q: I'm about to share my Claude Code plugin with other people. Which details about it should I fill in first?**

The plugin-dev manifest reference offers a recommended `plugin.json` that it describes as good metadata for distribution. It has eight fields: `name`, `version`, `description`, `author`, `homepage`, `repository`, `license` and `keywords`. The `author` object includes both a name and an email address.

```json
{
  "name": "code-review-assistant",
  "version": "1.0.0",
  "description": "Automates code review with style checks and suggestions",
  "author": {
    "name": "Jane Developer",
    "email": "jane@example.com"
  },
  "homepage": "https://docs.example.com/code-review",
  "repository": "https://github.com/janedev/code-review-assistant",
  "license": "MIT",
  "keywords": ["code-review", "automation", "quality", "ci-cd"]
}
```

This example sets no component path fields such as `commands` or `agents`. Every entry in it describes the plugin.